A freelance Flutter developer named Tomás is a day away from handing a video-calling feature to a fitness studio. His checklist says "confirm the package version," and he wonders whether a glance at the archive's filename counts.

The Video SDK Flutter troubleshooting notes in the partner-built Zoom plugin, part of Anthropic's knowledge-work-plugins repository, advise against relying on the filename. Their recommended action reads: "treat archive naming and package metadata independently; verify actual package version fields before rollout." The reason is an observed disagreement. A local archive's filename indicated `2.4.0`, but `pubspec.yaml` and the changelog content showed `2.3.10` references.

For Tomás this means two separate checks. He notes what the filename says, then opens the package and reads the version fields in its metadata, such as `pubspec.yaml`. He finishes that verification before rollout, as the notes direct, and does not assume that the name and the metadata agree.